How early should a ski resort guide submit its job? The developer wants Claude to rewrite thousands of trail descriptions before a Saturday morning relaunch. Test runs came back in minutes, so Friday at midnight looks safe.

Submitting earlier is wiser. The Message Batches API, which runs Messages requests asynchronously in bulk, processes each batch as fast as possible, and most batches complete in under 1 hour. "Most" is not a guarantee. The outer limit is 24 hours: a batch whose processing has not completed by then expires. Processing can also be slowed by current demand and by the developer's own request volume, and in that case more requests may expire at the 24-hour mark.

A schedule built on those numbers submits the batch on Thursday. That allows for the full 24 hours and leaves time to resubmit any trail descriptions whose requests expired.